Between back-to-back meetings, an account manager types a hurried request to Claude: help me get ready for my two o'clock with this account. He never says what kind of meeting it is.

The call-prep skill in the partner-built Common Room plugin covers this case. Its call-types guide tells Claude that when the user doesn't specify the call type, it should infer the type from context, using these pairings:

- A trial plus early signals means Discovery/Demo.
- An active CRM opportunity means Demo/Evaluation/Negotiation.
- An existing customer with a renewal date means Renewal/QBR (Quarterly Business Review).
- Expansion signals mean Expansion.
- Support tickets plus declining usage mean a Save call.

If his account shows support tickets and falling usage, the guide points to a Save call. The inference matters because the guide sets a different goal and different prep steps for each of its call types.